The privilege-log-review skill in Anthropic's litigation-legal plugin (claude-for-legal repository) explains that waiver doctrine differs by privilege type. According to the skill, waiver of attorney-client privilege is often broad, because subject-matter waiver can sweep in related communications on the same topic. Work-product waiver, by contrast, is described as narrower. The skill sets out this difference in Step 0, the research stage that Claude is told to complete before reviewing the entries on a privilege log.